`file` mounts, `github_repository` mounts and memory stores all behave differently in a self-hosted sandbox than in a cloud environment of Claude Managed Agents (beta). These are session resources: attached files, GitHub repositories and persistent cross-session memory. A self-hosted sandbox, set with `config: {type: "self_hosted"}`, runs tools in a container you control, so resource handling written for `type: "cloud"` should not be assumed to carry over unchanged.